**Inline PDF vs. Files API upload: does the route change which key encrypts it under CMEK?**

The route makes no difference. With customer-managed encryption keys (CMEK) on Claude Platform, files and attachments are encrypted with your key whether you send them inline with a request or upload them with the Files API. Your key also encrypts message content and your MCP and tool configuration, so the conversation, the attached documents, and the tool setup all fall under it.

This answer applies to Claude Platform. CMEK coverage for Claude Enterprise is documented separately, so check that coverage on its own terms instead of carrying the Claude Platform list over to it.